Reading through a transcript from a furniture retailer's order agent on `claude-opus-5-6`, an engineer finds a shell command that nobody on the team scripted, followed by a wall of instructions:

```
Bash("cat /mnt/skills/pdf/SKILL.md")
```

This is the normal way Agent Skills activate. A Skill is a directory of instructions and resources in the agent's file system. A short snippet from each available Skill, its name and description, is appended to the agent's system prompt. When a request matches a description, Claude "triggers" that Skill by reading its `SKILL.md` through a Bash tool call. The file's contents come back as the tool result, and only then do they occupy the context window.

For the engineer, the Bash call marks the point where the Skill came into play. The `description` deserves care when writing a Skill, and it must state both what the Skill does and when Claude should use it.